**If I write my own compaction prompt on Claude Sonnet 5.6, what do I lose around hidden values?**

*I run a word-guessing game whose system prompt says never to reveal the answer. Before customizing the summary prompt, I'd like to know what the default does with that.*

On Claude Opus 5.6 and Claude Sonnet 5.6, the default prompt for threshold compaction (the Messages API beta `compact-2026-01-12`, which summarizes older context) covers three points:

- It tells Claude to omit values that your system prompt or system messages say not to reveal.
- It says to keep the rule protecting each value.
- It permits the summary to include what the user shared.

Setting `instructions` on the `compact_20260112` edit discards that default entirely, so give the same three directions in your own prompt. Even then a summary can contain confidential values, so don't display it to your players.